Deleting a transcript is what ends its persistence in Claude Managed Agents (beta); up to that point it is kept, because a session is a stateful resource. The same holds for multiagent sessions, where each agent works in its own session thread. Apart from self-hosted Managed Agents under Legacy ZDR, the feature is not eligible for zero data retention (ZDR).